Going back to only the usage included in a Claude Pro, Max, or Ultra plan, with no switch to pay-as-you-go pricing at the limits, is an option whenever the subscriber wants it. Enabling extra paid use earlier doesn't lock it in. The subscriber opens Settings > Usage and disables usage credits, and from then on only the plan's included usage is available.